**What comes back after creating a plugin version, and what can be null?**

*I'm writing a typed parser for the Claude Plugins API (Claude Enterprise).*

Create Plugin Version (`POST /v1/organizations/plugins/{plugin_id}/versions`) returns a `BetaPluginVersion` object. Its non-nullable fields are `type` (always `plugin_version`), `id`, `plugin_id`, and `created_at`, an RFC 3339 timestamp. The rest may be `null`:

- `components`, the version's contents, is null when not enumerated.
- `content_scan` is null when the version hasn't been scanned.
- `created_by`, the uploader, is null when not recorded.
- `description` and `display_name` are null when the manifest declares none.
- `manifest_version` is the manifest's `version` normalized for display, or null.
- `reach` is `remote`, `privileged`, `contained`, or null.
- `release_notes` is null when none were supplied.